# How the MCP Inspector signs in to a remote MCP server

Remote Model Context Protocol (MCP) servers usually require authorization, so the MCP Inspector implements the full MCP authorization flow, which is built on OAuth, in each of its three clients: the web app, the command-line client (CLI) and the terminal interface (TUI). The tokens that result are shared on disk. A person who logs in once through any client can use that login from the other two.

The flow begins with a refusal. The Inspector connects to the server URL and receives `401`. When that response includes a `WWW-Authenticate` header, the header points at the protected-resource metadata URL (`resource_metadata`), and it may also name the scopes that the request requires. The Inspector then fetches the protected-resource metadata and the authorization-server metadata, which tell it the endpoints and the supported grants.

Next, the Inspector identifies itself to the authorization server. It uses whichever of four mechanisms is configured:

- dynamic client registration
- a pre-registered static client, given with `--client-id` and `--client-secret`
- a Client ID Metadata Document, given with `--client-metadata-url`
- an enterprise-managed identity provider (IdP)

The user's part comes after that. The Inspector opens the authorization URL in the browser, where the user signs in and consents. The authorization server redirects to the Inspector's callback URL and passes along an authorization code. The Inspector exchanges the code for tokens, persists them, and retries the connect that was originally refused.

Once the flow completes, the Connection Info view reports the outcome: the authorization status, the dynamically registered client, and the granted scopes.